**What is Pratham, and how big is it?**

Pratham is one of the world's largest education nonprofits. Anthropic's Claude customer case study on the organization says it was founded in India 30 years ago and reaches millions of children each year. Its programs cover a wide range, starting with early literacy and extending to vocational training. Inside India, Pratham's programs run in nearly every state. Beyond India, they have been adopted in more than 30 countries. The case study covers Pratham's use of the Claude Platform to give students personalized feedback on practice assessments.